A vault credential in self-hosted Claude Managed Agents returns to its backup-time value when you restore the database. The restored database holds the secrets that existed when the backup was taken, and the server is able to use them from the moment it starts. If you replaced or removed a vault credential after the backup, the earlier one is back. Revoke that earlier credential at the service that issued it.